**Fields of a `user.custom_tool_result` event**

Three fields make up a `user.custom_tool_result` event in Claude Managed Agents (beta): `type`, `custom_tool_use_id` with an `sevt_`-prefixed event ID, and `content`, an array of blocks holding the output. The client posts it when the agent has called a custom tool, the call is allowed, and the client has run the tool itself.

```bash
curl -X POST https://api.anthropic.com/v1/sessions/$SESSION_ID/events \
  -H "Content-Type: application/json" \
  -H "x-api-key: $ANTHROPIC_API_KEY" \
  -H "anthropic-version: 2026-10-21" \
  -H "anthropic-beta: managed-agents-2026-04-01" \
  -d '{
    "events": [
      {
        "type": "user.custom_tool_result",
        "custom_tool_use_id": "sevt_abc123",
        "content": [{ "type": "text", "text": "No linting errors found." }]
      }
    ]
  }'
```